Only part of January shows up when a library-catalog chatbot's developer downloads the month's Claude token counts. The workaround so far has been editing the dates and rerunning the command week by week. Both endpoints of the legacy Usage and Cost API (for Claude Console organizations) support pagination, which removes that chore. A first request, say with `limit=7`, returns fields like `"has_more": true, "next_page": "page_xyz..."`. The follow-up repeats the query and adds `page`:

```bash
curl "https://api.anthropic.com/v1/organizations/usage_report/messages?\
starting_at=2025-01-01T00:00:00Z&\
ending_at=2025-01-31T00:00:00Z&\
limit=7&\
page=page_xyz..." \
  -H "anthropic-version: 2026-10-21" \
  -H "x-api-key: $ANTHROPIC_ADMIN_KEY"
```

The loop keeps passing each new `next_page` value and ends when `has_more` is `false`. The same procedure applies to `/v1/organizations/cost_report`.